**Design note: warehouse tables for Claude token usage**

*Context.* A scheduled job loads rows from the Claude API's `GET /v1/organizations/analytics/usage` endpoint (Get Token Usage By Dimension). The endpoint is in beta, requires the `read:analytics` scope or an Admin API key, and returns 400 for organizations with HIPAA readiness enabled. Separate queries feed a team table, a Slack channel table and a tag table.

*Period column.* We store the `starting_at` of each returned row and not the one we requested. It is an inclusive RFC 3339 UTC timestamp. When `time_bucket_width` is set it marks the start of the row's bucket, and otherwise it is the requested value rounded down to the hour, so a request for 09:40 yields 09:00.

*Writes are upserts.* The data is typically refreshed every 4 hours, and loaded values can still move. Late events and reconciliation revise them until about 7 days after the calendar month ends, which means October 1 stays open until about November 7. The job reloads a month until that point has passed.

*Team table.* Grouped by `rbac_group_id`, a null ID is the single unassigned row: users with no RBAC group (team) on that UTC day. We keep it and label it "Unassigned".

*Channel table.* Grouped by `slack_channel_id`, a null gets the label "No channel recorded". "Not Slack" would be wrong, since null covers usage outside Slack, some Claude Tag (Claude in Slack) usage with no recorded channel, and usage from before channel attribution was enabled.

*Tag table.* Under the `claude_apps` namespace, a value that is not among the key's values arrives as `anthropic:unknown:<id>`, with the value's ID, or as `anthropic:unknown` when it has none. We store these strings unchanged because the endpoint accepts them as filters.